Tokens and PII (personally identifiable information) should stay out of the logs of a Zoom Team Chat integration, while request IDs and correlation IDs should go into them. The wording of the advice is "Log request IDs and correlation IDs (but avoid logging tokens / PII)." It sits under the Operational heading of "Security Best Practices", a page in the team-chat skill of the Zoom plugin, which is a partner-built Claude plugin in the anthropics/knowledge-work-plugins repository.